`browserFallback` is a boolean in the `inferenceIdpOidc` object of Claude Desktop on 3P (since version 2.7032.0). It applies to the broker sign-in flow, where `inferenceIdpAuthFlow` is `broker`, and lets the sign-in continue in the system browser if the OS Microsoft Entra broker is missing or reports a fault. The administrator registers the redirect URIs of both flows and leaves `resource` unset. After a fallback, the app stores any refresh token that the identity provider returns. A Conditional Access policy that checks the device can refuse the browser sign-in.